Claude Approvals has an organization policy setting for each GitHub organization, and an admin can alter two things about it: which repository holds the policy, and whether the policy applies. Either edit, scoped to a single GitHub organization, is logged by the Claude Compliance API. The `GET /v1/compliance/activities` feed reports it as `claude_code_approvals_org_policy_updated`.